Outstanding invoices are one of the things that users can check from a Claude conversation, according to the Claude marketplace listing for the Xero plugin. On this side of the accounts, the plugin has a tool named for invoices (`get_invoices`), one for an invoice summary (`show_invoices_summary`), one for repeating invoices (`get_repeating_invoices`) and one for aged receivables (`get_aged_receivables`).